The premium plan of a screenplay-feedback service includes zero data retention (ZDR) for the production companies that buy it. Claude runs through Amazon Bedrock, and the launch schedule lists "connect AWS accounts" on day one and "talk to Anthropic" later.

The order should be reversed. The service is adopting user profiles, which attribute each request to an end customer, and on Bedrock that involves linking AWS accounts to the Anthropic organization that creates the profiles. A business offering ZDR to end customers through a cloud platform should plan how to separate traffic with its Anthropic account team before linking any account or project.

Links can't be removed by the customer alone. On Amazon Bedrock, an account that needs ZDR also always starts its link from AWS instead of the Verification Portal, and the account team explains how.